Adspirer Marketing Analytics & Attribution, a read-only Claude marketplace plugin, has eight tools named for ad platforms:

```
google_ads_analytics
bing_ads_analytics
meta_ads_analytics
tiktok_ads_analytics
linkedin_ads_analytics
amazon_ads_analytics
walmart_ads_analytics
chatgpt_ads_analytics
```

Three further tools are named for Google measurement products, namely Google Analytics, Google Search Console and Google Tag Manager:

```
google_analytics
google_search_console
google_tag_manager
```